On a HiDPI display, a position measured in screenshot pixels may not match the same position in the screen's logical coordinates. Undoing the Claude API's image resizing then gets a point from Claude only as far as screenshot space. One more step is required before acting on the screen whenever the two systems differ: divide the rescaled x and y by the display scale factor.